**Allowing or denying a tool call before it runs, in the Python Agent SDK**

Four verdicts are available to a hook callback that examines a tool call ahead of execution: `"allow"`, `"deny"`, `"ask"` and `"defer"`. The verdict goes in `permissionDecision`, with its explanation in `permissionDecisionReason`. The same output may also carry an `updatedInput` dict and an `additionalContext` string. In `claude-agent-sdk` only `hookEventName` is mandatory in this structure, which is named `PreToolUseHookSpecificOutput`.

```python
async def validate_bash_command(input_data, tool_use_id, context):
    if "rm -rf /" in input_data["tool_input"].get("command", ""):
        return {
            "hookSpecificOutput": {
                "hookEventName": "PreToolUse",
                "permissionDecision": "deny",
                "permissionDecisionReason": "Dangerous command blocked",
            }
        }
    return {}
```